**How to update allowlists for a self-hosted Claude Managed Agents upgrade**

Proxies, firewalls, MCP servers, and model gateways that permit only known paths, headers, or fields can block a newer release of self-hosted Claude Managed Agents. Go through the places below while the old release is still running.

**1. Paths into your server (upgrades from 0.16.0 or earlier).** Find each proxy or firewall rule written for `/cma-onprem/` and create an equivalent for `/cma-server/`, the path that the new release calls. Leave the `/cma-onprem/` rules in place: old sandboxes and the console on your server continue to use them.

**2. Requests out to the Claude API (upgrades from 0.16.0 or earlier).** A filtering proxy needs two additions, the `anthropic-beta` header and the `thinking.block_binding` field. Where adding them isn't possible, turn off earlier thinking. On the same path, disable any proxy feature that adds `cache_control` to model calls.

**3. Trace headers (release 0.20.0, when you export traces).** Unlike 0.18.0, the server forwards a caller's `tracestate` header together with `traceparent`. Add `tracestate` to the accepted headers of every MCP server or model gateway that rejects headers it doesn't know.

**4. One case that an allowlist can't solve (Kubernetes, upgrades from 0.16.0 or earlier).** The dispatcher that manages sandboxes no longer follows redirects in the new release. If its `ANTHROPIC_BASE_URL` answers with one, replace the value with your server's final address. Stop the dispatcher and its sandboxes before making that edit, since changing the value on a running dispatcher can delete sessions' files.